**Q: I've got my tool's output and I'm about to send it back to Claude. No human typed it, so it feels odd to call it a user message. Which role does it get in the history?**

It goes in as `user`. In a tool-use conversation loop with Claude, the response Claude sends is appended to the message history with the role `assistant`, and the tool result blocks your server produces are appended with the role `user`. Both happen before the next request goes out. In Python, with helpers that append under each role and a `run_tools` helper that executes the requested tools, one round looks like this:

```python
add_assistant_message(messages, response)
tool_result_blocks = run_tools(response)
add_user_message(messages, tool_result_blocks)
```

The assistant message comes first and the results follow it.